Moving a chess-lesson chat backend from C# to TypeScript, a developer finds one piece that does not translate line for line. The old code never tracked which reply a text fragment belonged to, and the new code has to.

This follows from how the SDK accumulator helpers for Claude Managed Agents event deltas (beta, header `managed-agents-2026-04-01`) divide the work. Event deltas are live previews of the agent's text. Every helper handles the content-block `index` bookkeeping, spelled `Index` in C# and Go. Keying by event differs by language:

- **Go, Java, Ruby, C#:** the helper also keys the accumulating preview by the event's `id` (`ID` in C# and Go).
- **Python, TypeScript, PHP:** the developer keeps that map and folds each delta into the entry for its `id`.

The TypeScript port therefore needs its own map from event ID to preview. The buffered `agent.message` with the same `id` replaces the entry.